**Which Google Cloud route to Claude begins with setting up an account?**

Suppose a team wants to send requests in the Claude API format, with `model` in the request body and an `anthropic-version` header, and to pay through Google Cloud Marketplace. Its first job is account setup, and its second is sending an initial request. The route comes with a new Anthropic organization for the project, and Anthropic manages its rate limits. This order of account first and request second is the getting-started path for Claude Models on Google Cloud (Anthropic managed). The Google managed offering involves no Anthropic organization and opens with an SDK install instead.